The engineers at a game studio already coordinate over Telegram, and they ask their operations manager, Ayesha, to let Telegram messages reach their Claude Code sessions. She agrees, provided that Telegram is the only approved messaging plugin. The studio is on a Team plan.

Claude Code handles this with channels, through which plugins push messages into sessions. Two managed-only keys are involved. `channelsEnabled` turns channels on, which Team and Enterprise plans require, and `allowedChannelPlugins` lists the permitted plugins in place of the default Anthropic allowlist. Ayesha puts both in `managed-settings.json`:

```json
{
  "channelsEnabled": true,
  "allowedChannelPlugins": [
    { "marketplace": "claude-plugins-official", "plugin": "telegram" }
  ]
}
```

The single entry names the `telegram` plugin from `claude-plugins-official`, the official Anthropic marketplace, so it is the only channel plugin on the studio's allowlist.